**PDF input: what Claude receives for each page**

PDF input on the Claude API gives Claude two things for every page: an image of the page and the page's text as a string. Because the page image is included, Claude can answer questions about charts and diagrams in the PDF as well as its written text. An application does not need to pull charts out of a PDF before sending it in a document block.